In a parking-garage operator's database, saved "resume from here" markers sit in a table indexed by credential, and the developer plans a migration that wipes them whenever the credential changes. The job they serve pages through Claude activity events with a Console Admin API key.

The wipe is unnecessary. Pagination cursors in the Compliance API, the markers that hold a place in a paged list, are scoped to the organization and not to the key that fetched them. A cursor stored before a rotation works with the replacement key, so the table can be indexed by organization and the job continues where it stopped.

One thing may differ after the swap. A new Console Admin API key also receives the Safety Cases scopes when the Safety Cases API is available at the time it is created, so it can reach more than its predecessor did.